**Q: Before I compare these against my own records: the fingerprint that the Anthropic Terraform provider returns for a tunnel certificate is a SHA-256 of the DER form, isn't it?**

That's correct. In the `items` returned by the `anthropic_beta_tunnel_certificates` data source, `fingerprint` is the SHA-256 fingerprint of the certificate's DER encoding, written as lowercase hex. It is a read-only string. When you compare it with your own values, use the same algorithm, the same DER encoding and lowercase hex. This configuration prints the fingerprint of every returned certificate:

```hcl
data "anthropic_beta_tunnel_certificates" "example" {
  tunnel_id = "tnl_..."
}

output "fingerprints" {
  value = [for c in data.anthropic_beta_tunnel_certificates.example.items : c.fingerprint]
}
```